Pressed for time, a product counsel pastes one sentence about a new customer chatbot and hopes to get its EU AI Act category back without any questions. Claude, following the `/ai-inventory` skill in the ai-governance-legal plugin of Anthropic's claude-for-legal repository, is told not to do that. The skill's guardrail is "Never classify silently": the classification walk-through must be visible to the user, and Claude must not auto-classify a system from its description.

For a system already in the inventory, the counsel runs the walk-through by ID:

```
/ai-inventory classify sys-002
```

It updates the record's role, its risk tier, and the `role_basis` and `tier_basis` fields that state the reason for each. The tier step checks, in order, prohibited practices, high-risk areas, general-purpose AI, limited risk and minimal risk, in view of the counsel.